Pine Script, JavaScript or Python can each be used to write a custom indicator for trading strategies backtested from Claude. Once authored in one of these three languages, the indicator can be put to use in a strategy. The plugin that supports this is TextToQuant, listed in the Claude marketplace as a tool for backtesting strategies written in plain English on real market data.